DataHub's MCP server, offered as the DataHub plugin in the Claude marketplace, has a group of tools for glossary terms. The glossary tools include these five:

```
create_glossary_term
create_glossary_term_version
get_glossary_term_versions
compare_glossary_term_versions
propose_create_glossary_term
```

Three of the names refer to versions of a term, and the other two refer to creating a term or proposing its creation.